# Worked example: getting a service connected for a Claude Tag channel

Priya uses Claude Tag, which is Claude in Slack, in her team's channel. She asks it to look something up in the team's issue tracker, and Claude answers that it has no connection for that service.

**Step 1: find the cause.** The likely explanation is that the channel hasn't been given a connection for the tracker. Priya asks her admin to add one for this channel. The admin here is the person who manages the organization's Claude account at claude.ai, who often isn't the Slack administrator.

**Step 2: return to the thread.** The admin adds the connection, yet Claude in Priya's thread still doesn't list or offer the tracker. Nothing is broken. Claude isn't told about a connection added after its session started, although the connection is usable. Priya can ask Claude to use the tracker by name in the same thread, or she can start a new thread, which picks up the connection on its own.

**Step 3: confirm.** In a new thread she asks:

```
@Claude what can you access from this channel?
```

The tracker appears in Claude's list, which shows that the fix worked.

**Step 4: repair the scheduled job.** Priya's team also has a scheduled job that is missing the new connection. For a scheduled job the remedy is to edit the schedule or recreate it, so she edits it.